**Recipe: upload a board game rulebook once and question it with Claude**

*Goal:* answer players' questions from a PDF rulebook, using the Files API, the Messages API and the Python SDK.

```python
import anthropic

client = anthropic.Anthropic()

with open("rulebook.pdf", "rb") as f:
    rulebook = client.files.upload(file=("rulebook.pdf", f, "application/pdf"))

message = client.messages.create(
    model="claude-opus-5-6",
    max_tokens=1024,
    messages=[
        {
            "role": "user",
            "content": [
                {
                    "type": "document",
                    "source": {"type": "file", "file_id": rulebook.id},
                },
                {"type": "text", "text": "How is the board set up for three players?"},
            ],
        }
    ],
)
print(message.content)
```

*The upload.* The `file` argument is a tuple of filename, binary file object and MIME type. Keep `rulebook.id`, because that value is the `file_id` that `document` blocks use to refer to the upload.

*The message.* One user message holds both blocks. The `document` block leads and the `text` block with the question comes second, in line with the practice of putting PDFs before text.

*The answer.* `claude-opus-5-6` uses the rulebook's contents when they are relevant to the question. It can draw on written rules and on visual content alike, so a setup illustration is as usable as a paragraph.

*Variation.* If the app needs particular values instead of a written reply, pair the PDF with tool use. Claude can pull specific details from the document, such as the number of starting cards, and use them as tool inputs.

*Availability.* This recipe doesn't work on Amazon Bedrock or on Google managed Claude Models on Google Cloud, which accept only base64 sources. Microsoft Foundry requires a Hosted on Anthropic deployment for `file_id`.